An application that holds only a session ID and wants the files its agent produced has two steps to take in Claude Managed Agents, a beta feature. First it lists files through the Files API, restricted to that session. Then it downloads each one by file ID. The restriction works only if the list request carries the beta header `managed-agents-2026-04-01`, which explains why SDK and CLI examples use the `beta` namespace and supply the header explicitly. The parameter that takes the session ID is `scope_id`, written `scopeId` in Java, `scopeID` in PHP, and `ScopeID` in C# and Go.